**The Zoom Plugin's Meeting SDK macOS Guide: What It Covers and What It Was Checked Against**

Anthropic's knowledge-work-plugins repository on GitHub includes a partner-built Zoom plugin, a Claude plugin for planning, building and debugging Zoom integrations. One of its skill files, `partner-built/zoom-plugin/skills/meeting-sdk/macos/macos.md`, is the Meeting SDK macOS Guide.

The guide's subject is integrating the Zoom Meeting SDK (software development kit) on macOS. Four areas fall within its scope: the default and custom user interface (UI) options, authentication, joining and starting meetings, and the in-meeting feature controllers.

Under the heading "Validation Snapshot", the guide records the material that stands behind it. Three kinds of material are listed.

The first is documentation. The coverage includes the get-started and integrate pages, the start/join/auth paths, default UI, custom UI, service quality, and the error-code pages.

The second is an API reference snapshot, which includes class/protocol maps, globals/functions pages and file-level references.

The third is a local copy of the SDK. The package that was checked is `zoom-sdk-macos-6.7.6.75900`, and it came with `ZoomSDKSample` and native macOS app sources.

The scope and the snapshot overlap closely. Default UI and custom UI appear in both, and the authentication, join and start topics in the scope match the start/join/auth paths in the documentation coverage. Service quality and error-code pages appear in the snapshot's documentation list, though the scope statement does not name them.